A customs-classification assistant sets thinking, effort and a task budget on its main request. Its developer is about to copy all of them onto each backup model by hand.

With server-side fallback on the Claude API under the `server-side-fallback-2026-07-01` beta, that copying is unnecessary. For `output_config.effort`, `output_config.task_budget`, `thinking`, and `speed`, each attempt in the `fallbacks` list takes:

1. the value on its own entry;
2. otherwise the request's value, when the fallback model supports it;
3. otherwise the fallback model's default, without an error.

Copying can even hurt, since an invalid value on a supported field still returns a 400 error. One example is `speed: "fast"` on an entry whose model lacks fast mode. The response doesn't say what an attempt ended up using, except for `usage.speed`.